**Limits on resumption tokens**

Resumption tokens, which the Resumable Messages beta (header `resumption-2026-10-08`) issues so that a later request can resume a Claude turn, are limited in lifetime and in size. An expired token produces a 400 `invalid_request_error` with the code `resumption_token_unusable`. The same code appears when a request is outside the token's scope or the API cannot use the token. A token is also not guaranteed, because some stops return none. Without a usable token, the developer retries an earlier resuming request, starts again, or asks Claude to continue.